**What a Claude Cowork plugin is built around**

A Claude Cowork plugin is a package built around workflows. This holds for both shapes that plugins take: the end-to-end process whose skills run as sequential steps, and the bundle of a team's most-used skills. "Renewal prep for our customer success team" is a plugin, as are "equity research for our fund" and "the monthly board cycle for the CFO's office".